**Q: I've written `register.js` for my Claude Code mod. How does Claude Code find it? Is the path relative to the plugin root?**

The path is relative to `hooks.json`. When Claude Code loads a plugin, it reads the plugin's `hooks/hooks.json`. The `modules` key in that file gives the path to your code, and having that key is what makes the plugin a mod. List one path in it.

With `register.js` saved in the same `hooks` directory, the file looks like this:

```json
{
  "description": "The first-mod hooks module",
  "modules": ["./register.js"]
}
```

Use Claude Code v2.1.287 or later when creating mods.